**Am I stuck with whatever a Claude model does with old thinking? On Claude Opus 4.8 I'd like less of it kept, and on Claude Haiku 4.5 I'd like more.**

You can change both with the same Claude API feature, thinking block clearing. Each model has a default for the thinking blocks you send back. Claude Opus 4.8 keeps thinking from all earlier turns, and Claude Haiku 4.5 keeps only the turn in progress. Clearing changes the default in either direction, and it covers progress updates as well as thinking blocks. If you use prompt caching, account for one side effect: when a block is cleared, the cached tools and system prompt are kept, but messages miss the cache from that block onward.